A site reliability engineer named Tomasz has wrapped every Claude call in his company's .NET order system with hand-written timers, so that slow requests show up next to database and HTTP timings. The wrappers are tedious, and new developers keep forgetting to add them.

The order system uses `Anthropic.Foundry`, the Foundry package of the Anthropic C# SDK, and that package can produce trace data itself. Version 0.8.0, released on 2026-10-14, added native support for OpenTelemetry tracing to the client. A trace is made of spans, which are records of individual operations, and the SDK emitted its own. Tomasz can upgrade to a version with this support and add the `com.anthropic.sdk.csharp*` source to his tracer provider, which is how an application got the SDK's spans in that release.